**Q: I'm on Windows and `source .venv/bin/activate` doesn't look right. How do I prepare Python for the example scripts in the Claude Agent SDK Excel Demo?**

On Windows, the activation command is `.venv\Scripts\activate`; the other steps stay the same. The Excel Demo keeps its spreadsheet-generating Python scripts in the `agent/` directory, and they need Python 3.9+. Starting from the `excel-demo` folder, enter that directory, create a virtual environment (an isolated set of Python packages), activate it and install the requirements:

```bash
cd agent
python -m venv .venv
source .venv/bin/activate  # On Windows: .venv\Scripts\activate
pip install -r requirements.txt
```

After that you can run the examples, such as `python create_workout_tracker.py` or `python create_budget_tracker.py`. The demo is intended for local development only.